**Decision Guide: Matching a Task to Collibra's MCP Tools**

Collibra's MCP server connects AI assistants to an enterprise data intelligence platform. Its Claude marketplace listing calls it "Governance-aware and built for data stewards, analysts, and engineers alike." The listing does not assign tools to particular roles, so this guide sorts three groups of tools by task.

**If the question concerns technical lineage,** choose among four tools. The server supports exploring lineage in both directions, and the names mark the direction: `get_lineage_upstream` for upstream and `get_lineage_downstream` for downstream. Two further tools complete the group, `get_lineage_entity` and `get_lineage_transformation`.

**If the task is managing data classifications,** two tools name that job. `add_data_classification_match` is the one for adding a match, and `remove_data_classification_match` is the one for removing it.

**If the work involves a data contract,** four tools apply. Their names are `init_data_contract`, `list_data_contract`, `pull_data_contract_manifest` and `push_data_contract_manifest`. The pull and push tools both refer to the contract's manifest, while the init and list tools refer to the contract itself.

The tool names give a quick way to tell the groups apart. All four lineage tools begin with `get_lineage_`, both classification tools end in `_data_classification_match`, and every data contract tool contains `data_contract`.